One bad actor among the hundreds of agencies using an ad-copywriting platform worries its founder. Every agency's request goes to Claude under the platform's single organization, so from Anthropic's side the traffic looks like one customer's.

User profiles address this. Anthropic launched them on October 20, 2026 so that a developer can tell Anthropic which end customer each API request is for. When a company operates a platform or gateway, or resells API access, a safety enforcement action can then apply to one end customer instead of the whole organization.

Profiles are managed through the `/v1/user_profiles` endpoints, which the SDK and the `ant` CLI support. The platform would keep a profile for each agency and identify the agency behind each request. Since October 21, 2026, the `enforcement_status` and `enforcement_actions` fields on a profile have shown whether Anthropic restricted or banned that customer.